**Migration checklist: moving a service from an API key to federated credentials**

Replacing a long-lived Anthropic API key with Workload Identity Federation (WIF) means that the Anthropic SDK trades a JWT from your identity provider for a short-lived token. Leftover or half-finished environment settings can stop that trade from ever starting, so check these three items before cutting over.

**1. Remove the old credential.** `ANTHROPIC_API_KEY` and `ANTHROPIC_AUTH_TOKEN` take precedence over federation. While either one is set, the SDK authenticates with it and does not federate.

**2. Remove it completely, not by blanking it.** An exported credential variable whose value is an empty string can still win its slot in the precedence order. Authentication then fails with an empty credential.

```bash
# Wrong: the variable still exists and can win precedence
export ANTHROPIC_API_KEY=""

# Right
unset ANTHROPIC_API_KEY
unset ANTHROPIC_AUTH_TOKEN
```

**3. Supply all three federation inputs.** The SDK needs the rule, the organization and the identity token:

```bash
export ANTHROPIC_FEDERATION_RULE_ID="fdrl_..."
export ANTHROPIC_ORGANIZATION_ID="<organization UUID>"
export ANTHROPIC_IDENTITY_TOKEN_FILE="/var/run/secrets/anthropic.com/token"
```

`ANTHROPIC_IDENTITY_TOKEN`, which holds the literal JWT string, can stand in for the file variable. When any of the three inputs is unset and no profile is active, the SDK reports missing credentials rather than attempting an exchange. Configuring a profile is the alternative to setting the three variables.

| What you observe after cutover | Item to revisit |
| --- | --- |
| Requests still authenticate with the API key | 1 |
| Authentication fails with an empty credential | 2 |
| The SDK says credentials are missing | 3 |